**I picked my S3 bucket for transcripts, hit save, and got an error with no list of failed checks. Nothing about Human Review either. Keep retrying?**

First look at the names of the bucket's IAM roles. In Enterprise Frontier Safeguards (EFS, in beta), a failed workspace save counts as a refusal under **Safety Case and Transcript storage** when three things hold: you selected a bucket under that setting, the Claude Console lists no checks, and the error doesn't mention Human Review. That describes your case.

If the roles have fixed names, such as `anthropic-efs-ingest`, the bucket can't receive Transcripts and Safety Cases, and trying again doesn't help. You need a new bucket. On Claude Platform on AWS, ask your Anthropic account team before doing anything else.